A hobbyist beekeeper saw published figures about how people use AI and wondered whether his odd, very specific questions to Claude could be recognized in them. Anthropic may share aggregate, privacy-preserving insights about how its AI systems are being used with external audiences or with the public. Clio, Anthropic's system for this kind of analysis, protects against recognition through careful aggregation thresholds. These thresholds require each insight to represent a meaningful diversity of users and inputs, so a single person's distinctive habits cannot stand alone as a published finding. That requirement is what guards against identifying an individual's specific usage patterns. What reaches outside audiences is a picture of broad use across many people.